**I assumed the Razorpay plugin's tool list for Claude mixes `create_` and `update_` tools in with the lookups. Correct?**

No. The Razorpay plugin's listing in the Claude marketplace shows 24 tools, and every one of their names begins with `fetch_`. None starts with `create_` or `update_`. The 24 tools cover seven areas: three for payments, three for orders, two for payment links, five for QR codes, four for refunds, five for settlements and two for payouts. Examples include `fetch_payment`, `fetch_all_orders`, `fetch_qr_code` and `fetch_settlement_recon_details`. The listing's description uses verbs such as query, track, monitor and review for what merchants do with their data.